**How to audit a support chatbot for beta dependencies**

This procedure sorts the Messages API features that a chatbot uses on Claude Models on Google Cloud (Anthropic managed) into those with a beta label and those without. The offering is the Claude API, run by Anthropic and reached through a Google Cloud project.

1. **Start with tool calls and output.** Forced tool use, parallel tool use, programmatic tool calling, structured outputs with strict tool use, and message streaming with fine-grained tool streaming are all unlabeled. Mid-conversation system messages are unlabeled too, but two features under them are beta: mid-conversation tool changes and turn-scoped system messages.

2. **Move to long conversations.** Token counting and prompt caching have no beta label. For caching, that covers the default 5-minute duration, the 1-hour duration, automatic caching, explicit cache breakpoints and cache diagnostics. Mark as beta any use of context editing, on-demand compaction, threshold compaction, message threads or Resumable Messages.

3. **Search the code for SDK helpers.** Flag the tool runner, the tool runner compaction helper, memory tool helpers, client-side MCP helpers, client-side fallback, and the browser and computer use SDK toolsets. Leave SDK middleware, SDK tracing and typed structured output helpers unflagged.

4. **Finish with refusal handling.** Classifier refusals and streaming refusals are supported with no beta label. The three options under classifier refusals (server-side fallback, client-side fallback and fallback credit) are beta. So are Enterprise Frontier Safeguards, Enterprise Frontier Safeguards for customer traffic and the Safety Cases API.

A bot that streams strict tool calls over a cached prompt has nothing to flag. Adding threshold compaction and server-side fallback puts two entries on the beta list.